A university IT group is linking its course-scheduling tools to Claude from a campus network with a strict firewall and a forward proxy. The link never comes up, and the built-in diagnostic reports a network failure.

For an MCP tunnel in Claude Enterprise, that diagnostic is the tunnel client's `doctor` command, and the fix depends on which check fails.

When the DNS or TCP check fails, the group compares its firewall rules with the outbound connections that the tunnel stack needs.

When the TLS check fails, they first find out whether their forward proxy intercepts TLS. If it does, they apply the fix for the `certificate signed by unknown authority` error. If no forward proxy intercepts TLS, they check the firewall. On this campus, the useful first question for the network team after a TLS failure is whether the proxy intercepts the stack's traffic.